A graduate student rerunning a study of how language models summarize folk tales finds that one script fails on every call. The other scripts work with the same API key. The failing one requests `claude-3-opus-20240229`.

That identifier is Claude Opus 3, which Anthropic retired on January 5, 2026. All requests to it have returned an error since then, so retrying or rotating keys will not help.

There are two ways forward. For ordinary applications, Anthropic recommended upgrading to Claude Opus 4.5, which offered significantly improved intelligence at a third of the cost. A replication study needs the original model, though, and the retirement included an exception for that audience: researchers could request ongoing access to Claude Opus 3 on the API through the External Researcher Access Program.